**Q: I've run sandboxed agents before. My guess is the daily-brief quickstart disables `web_search` and `web_fetch` because the network allowlist doesn't cover them. Is that the reason?**

Yes. In the daily-brief Managed Agents quickstart (anthropics/claude-quickstarts), `agents/daily-brief/environment.yaml` holds the sandbox's network allowlist, which lets it reach only `slack.com` and the GitHub MCP server. The toolset's `web_search` and `web_fetch` run outside the sandbox and are not bound by that allowlist, so they are disabled in `agents/daily-brief/agent.md`. According to the README, the two measures together leave injected text, meaning instructions planted in messages or pull requests the agent reads, no route out except the destination channel.